A dashboard built on Security posture results from Claude Platform's Compliance API often wants both a verdict and an explanation for each control. The verdict is `rating`, and the explanation it follows from is `status`, as in this excerpt:

```json
"status": "failed_check_accepted_risk",
"rating": "passed"
```

Alongside those, every object in the `controls` array supplies `id` and `display_name` for identification, plus `section`, `setting_name`, `current_value`, `desired_state` and `attestation`.